An engineer at a robotics firm asks Claude Opus 5.6 to explore why a gripper arm drifts after hours of use. At effort `high` the analysis is sound but settles sooner than she would like, and she is happy to wait for a longer investigation.

Adaptive thinking, in which Claude decides per request whether and how long to think, has two effort levels above `high`. At `xhigh`, Claude thinks more readily and more deeply than at `high`, and the level is meant for long exploration such as this fault hunt. At `max`, Claude thinks the most readily and the most deeply, with no limit on length apart from `max_tokens`.

That makes `max_tokens` the number to check before moving up. At `high` effort and above, Claude is more likely to use all of it, so the request should leave room. Neither level guarantees a thinking block.